**Getting rankable findings out of a review model**

A downstream filter can rank review findings only when each one carries something to sort on. That is why the code-review prompt recommended for Claude Sonnet 5 ends with this request:

```text
For each finding, include your confidence level and an estimated severity so a downstream filter can rank them.
```

Earlier in the same prompt, Claude Sonnet 5 is told to list all issues it discovers, uncertain and low-severity ones included, and to skip any filtering by importance or confidence because a separate verification step handles that work.